**Which files define the output format and the confidence ratings for Brand Voice guidelines?**

Two reference files belong to the guideline-generation skill in Tribe AI's Brand Voice plugin, found in Anthropic's knowledge-work-plugins repository.

`references/guideline-template.md` is the complete output template, with all sections, field definitions and formatting guidance. The skill has Claude follow it when merging findings into one guideline document.

`references/confidence-scoring.md` holds the confidence scoring methodology, thresholds and examples. Claude is told to use it when rating each section of the guidelines as high, medium or low confidence.